A retrospective, as structured by the stakeholder-update skill in Anthropic's product-management plugin, is a five-step meeting for reflecting on what went well, what did not, and what to change. Setting the stage reminds the team of the goal and creates psychological safety. Gathering data collects what went well, what did not go well and what was confusing. Generating insights identifies patterns and root causes. Deciding actions picks 1-3 specific improvements to try next sprint. The close thanks people for honest feedback.